A graduate student who trades crypto finds a site selling digital tokens said to represent Anthropic shares. Another site offers something it labels a "forward contract" on the same stock. He reasons that since neither is a plain share sale, the company's rules on selling stock might not matter.

The packaging makes no difference to Anthropic's warning. Any third party claiming to sell Anthropic shares to the general public is likely offering an investment that may have no value, whether the method is a direct sale, a "forward contract," a tokenized security or some other mechanism. The cause is Anthropic's transfer restrictions: its bylaws void any sale or transfer of stock, or of an interest in stock, that its Board of Directors has not approved. Both products the student found fall within that warning.